Claude Opus 5.6, Opus 4.6, Sonnet 5.6, Sonnet 4.6, Fable 5.2 and Mythos 5.2 are missing from one AWS platform's list for keep-tail compaction, the beta that replaces early turns with a summary and resends the latest turns unchanged. The eleven models it does cover are Claude Haiku 5.5; Sonnet 5 and 5.5; Opus 4.7, 4.8, 5 and 5.5; Mythos 5 and 5.1; and Fable 5 and 5.1. This list belongs to the Messages API on Amazon Bedrock, as distinct from Amazon Bedrock (bedrock-runtime).